Suppose a team on Claude Platform on AWS wants safeguards on some requests and not on others. The way to draw that line is with separate workspaces, because Enterprise Frontier Safeguards (EFS, in beta) applies to all requests to all models inside a workspace that has it enabled. The covered traffic must go to a workspace other than the Default Workspace, where EFS is unavailable.